# Troubleshooting: `Error: Invalid --agents configuration:`

**Symptom.** You launch Claude Code with `--agents`, the flag that defines subagents on the command line, and `claude` exits with code 1 without starting a session:

```text
Error: Invalid --agents configuration:
<what failed>
```

Before v2.1.242, Claude Code started the session anyway despite an invalid value.

**Diagnosis.** The lines after the first one tell you which check failed.

| What you see | What failed |
| :- | :- |
| One `invalid JSON:` line with the JSON parser's own message | The value begins with `{` but doesn't parse, or the contents of an `--agents` file don't parse |
| One line per problem | The JSON parses, but an agent definition doesn't match the schema for CLI-defined subagents |
| `<name>: agent names must not start with '-'` | An agent name begins with a hyphen |

The checks run in the order of the table, and Claude Code stops at the first one that fails. A value with broken JSON and a badly named agent shows only the JSON problem until you repair it.

**Long output.** If there are more than 20 problem lines, Claude Code prints the first 20 and replaces the rest with `…and N more`.

**Fix.** Correct each listed problem and run the command again. Expect a new kind of problem to appear if the value had more than one.

**A related message.** `Error: --agents file not found: <path>` is printed in place of the configuration error when no file exists at the given path. It can appear even if you meant to pass inline JSON: a value that doesn't begin with `{` and isn't valid JSON is read as a path, so JSON that your shell mangled can end up here. Check the path or the quoting.